Start, activate, call, detach, end: that sequence puts a Claude API request made with the Anthropic PHP SDK beneath a span owned by the application. The last two steps belong in a `finally` block around the call. The span itself comes from an OpenTelemetry tracer, and the tracer is obtained from the global tracer provider through the class `OpenTelemetry\API\Globals`.

```php
use OpenTelemetry\API\Globals;

$tracer = Globals::tracerProvider()->getTracer('my-service');
$span = $tracer->spanBuilder('summarize_issues')->startSpan();
$scope = $span->activate();

try {
    $message = $client->messages->create(
        maxTokens: 1024,
        messages: [['role' => 'user', 'content' => 'Hello, Claude']],
        model: 'claude-opus-5-6',
    );
} finally {
    $scope->detach();
    $span->end();
}
```